To see whether an AWS trust policy fits the identity tokens that a Claude Tag connection uses, you can paste the policy into the console and compare it with that connection's token format. The comparison happens in the browser, and the connection stays as it was. Under Federated agent access, find the AWS role's row in the **Cloud roles** table and use **Check trust policy**.